A benchmark harness for a trivia-question generator has to hold as many variables steady as possible, including which geography handles the model requests during a test run. The production agent has no geography set, and the team would rather not edit it. Claude Managed Agents (beta) lets a single session carry its own pin. Creating the session with an `agent` object of `type: "agent_with_overrides"` and including `inference_geo` inside the `model` override fixes the geography that serves that session's model requests, even when the agent's model has no pin.

The value is validated at session creation against the workspace's `allowed_inference_geos`, so the team should choose a geography from that list. Because a `model` override replaces the agent's `model` object in full, it also needs the model `id`, plus `effort` if the agent's level should be kept.